**Q: What's Translator A's job in the Claude Code Migration Kit bakeoff?**

The bakeoff in `prompts/03-stress-test.md` uses dual translators, A and B, which port the same files in separate contexts and separate workspaces. Translator A is the one bound to the migration's rulebook. It works in a throwaway worktree on a branch that never merges, and it follows the rulebook to the letter. For every nontrivial choice, it cites the rule behind that choice. When the rulebook has nothing to say about a situation, Translator A flags the silence inline rather than inventing a policy to cover it.